A CRM connection is the required context for sales deal preparation with Claude. Linking a customer relationship management system such as HubSpot or Salesforce lets Claude search opportunities and pull deal data. Claude needs that access in order to find comparable deals and analyze them, which is how a salesperson learns what has worked in similar situations before going into the next conversation.